**Handing an agent its first task while creating a Bedrock session**

One request can pick an agent, point at a sandbox, assign an IAM role, deliver an opening message and name a Managed Agents session (beta) on Amazon Bedrock. The matching Create Session fields are `agent`, `environment_id`, `execution_identity`, `initial_events` and `title`. A plain ID string in `agent` pins the agent's latest version. With no S3 resource and no S3 skills folder, as below, a request with `initial_events` can wait for the sandbox and fail if it does not start.

```json
{
  "title": "Claim 2291",
  "agent": "agent_011CZkYpogX7uDKUyvBTophP",
  "initial_events": [
    {"content": [{"text": "Summarize claim 2291.", "type": "text"}], "type": "user.message"}
  ],
  "execution_identity": {"type": "aws_role", "role_arn": "arn:aws:iam::111122223333:role/ExampleRole"},
  "environment_id": "arn:aws:bedrock-agentcore:us-east-1:111122223333:runtime/example-sandbox-a1b2c3d4e5"
}
```